# Presenter's timeline for the Research Desk workshop

Anthropic's Research Desk workshop (`research-desk` in anthropics/cwc-workshops, built on Claude Managed Agents) includes presenter notes for running it in front of a room.

**The night before.** Create the agent and staff the desk from the Setup tab, then seed it. A fresh clone is fine, because the script works with the TODO stubs unfilled.

```bash
npm run seed -- NVDA AMD --reset
```

The command analyzes both tickers, leaving a finished session in the Console, rows in Scorecards and notes in Memory. It also clears `head_session_id` so the live chat starts fresh, clears the progress file of the `/workshop` coach, and restores the stubs with `git checkout HEAD -- .` and `git clean -fd src`, scoped to the research-desk directory. Uncommitted code changes there are discarded, while `desk.json` and `outputs/` survive because they are gitignored. Restart `npm run dev` and bookmark one seeded session's Console URL.

**Acts 1 and 2.** Fill TODOs 1–4 with the room, but do not click **Create your agent** or **Staff the desk** again. Either button works, yet it creates duplicate resources and a fresh memory store, orphaning the seeded notes. Show the head of research's versions in the Console instead.

**Act 3.** Analyze a ticker that was not seeded, such as MU or AVGO, and walk through the seeded session while it runs.

**Act 5.** Ask the head of research about three tickers, which takes about 10 minutes of fan-out. With seeded notes in memory, the head reads memory first and dispatches analysts only for what it doesn't know.

**Act 6.** Click **Run now** on the existing deployment rather than creating a second one.